**Why a Claude Code session carries on after a mod error**

A mod's hook can crash, hang until it times out, or hand back a malformed result, and the Claude Code session keeps working. For a hook without a `.catch` handler, Claude Code checks how far the hook got. One that never reached its `next` call is skipped, so the following handler takes over; a guard that fails this way therefore stops nothing. One whose `next` had already resolved keeps the result produced downstream, with no repeat run. This is Claude Code's default handling of a hook that fails.